As a peer mentor for first-year students, Tomás gets asked how to use AI sensibly. He wrote a list of tips on a whiteboard, but it reads as a jumble, and the general advice he finds online seems written for office workers.

He would be better served by AI Fluency for students, a Claude Academy course that takes a defined structure and applies it to student life. That structure is the 4D framework, made up of delegation, description, discernment, and diligence. Because the course is set in student life, with a focus on learning, career planning, and academic success through responsible AI collaboration, it speaks to the people Tomás mentors. He can take it himself, organize his advice under the four terms, and point first-years to it in the Claude for higher education collection.